To get less thinking from Claude Fable 5.2, reduce the effort level rather than adding prompt text. At `medium` effort and above, the model keeps thinking even when the prompt says "answer directly without deliberating." Teams coming from Claude Fable 5.1, which generally followed that kind of line, should remove these think-less instructions from their prompts and rely on effort, the control for thinking depth, to do the job.